"It's brand new, so logging runs from the first second, right?" writes an engineer on a book-blurb writer for public libraries, just after creating a workspace for a new library system.

Only partly. His company offers Enterprise Frontier Safeguards (EFS), and he created the workspace with EFS on in the organization that carries customers' traffic. Such a workspace has Access Transparency, the Compliance API record of Anthropic personnel's access to your data, turned on before its first request.

Being on and recording are separate moments, however. Recording can start up to 2 hours after Access Transparency turns on, in new workspaces as in existing ones, and access during those hours might get no record. His launch notes should mention that window. The same timing applies on Claude Platform, Claude Platform on AWS, and Claude Models on Google Cloud (Anthropic managed).